"not available through this server" is the refusal a caller sees from the TypeScript MCP server for Claude Managed Agents (anthropics/claude-quickstarts), and the message is identical for real and nonexistent IDs. It appears when `get_agent` or `create_session` is handed an `agent_id` outside the permitted set. It also appears when a tool receives a `session_id` whose session, looked up before anything is sent, interrupted, archived or streamed, belongs to an unlisted agent. `list_agents` likewise returns only the permitted agents. The permitted set is whatever the operator names in `ALLOWED_AGENT_IDS`.